Your starting point on Claude Platform on AWS depends on what Anthropic has already done for your organization. If your Anthropic account team has granted access, there are no terms left for you to accept. If Anthropic hasn't approved your organization, submit an application before trying to accept anything, since only eligible organizations qualify. These are the entry paths to Enterprise Frontier Safeguards (EFS), which is in beta.